"1250 of None" is what a terminal tool at an e-book lending service prints for the head of catalog. The developer wanted a line per person showing Claude spend against their ceiling, and assumes this person's data is missing.

Nothing is missing. In the Spend Limits API for Claude Enterprise organizations, a null `amount` means the member has no cap. Replace it with a word when printing. This Python SDK beta call needs an Enterprise Admin API key with `read:spend_limits`:

```python
client = anthropic.Anthropic()

effective_limits = client.beta.organization.spend_limits.effective.list(
    user_ids=["user_01AbCdEfGh"], period=["monthly"]
)

for effective_limit in effective_limits:
    scope = effective_limit.scope
    if scope.type == "user":
        amount = effective_limit.amount or "unlimited"
        print(f"{scope.user_id}: {effective_limit.period_to_date_spend} of {amount}")
```

The check on `scope.type` keeps rows about a user before reading `scope.user_id`. Both figures are strings in minor units such as cents. `period_to_date_spend` is informational, since it reads `"0"` when the spend reading is temporarily unavailable.